**Q: I'm new to this and want to call Claude Opus 4.5 from C#. Which SDK release started supporting that model, and did anything else come with it?**

Support for Claude Opus 4.5 came in version 10.3.0 of the Anthropic C# SDK, released on 2025-11-24. The same release added support for four other API capabilities: Effort, advanced tool use features, Autocompaction and Computer Use v5. If your project uses an older release such as 10.2.0, move to 10.3.0 or later for that support. Version 12.0.0, released on 2025-12-10, listed the same group of additions again among its features.